`anthropic.Anthropic` is the client class that Python code uses for Claude Managed Agents once `pip install anthropic` has run. Constructed with empty parentheses, it resolves credentials from the environment: `ANTHROPIC_API_KEY`, `ANTHROPIC_AUTH_TOKEN`, or a profile from `ant auth login`. That form is preferred for local development, where keys should not be hardcoded. The `api_key=` argument is meant only for injecting a specific key.

```python
import anthropic

client = anthropic.Anthropic()

# Only when one specific key must be injected
client = anthropic.Anthropic(api_key="your-api-key")
```